**We're on Premium seats. A colleague told me Claude's pooled budgets only exist for usage-based Enterprise plans. Is that true?**

Your colleague has part of it. Pooled budgets, which give a group one shared monthly amount in Claude, are available on usage-based Enterprise plans, and they are also available on Standard or Premium seat plans. The seat plans come with two conditions. Usage credits must be enabled, and the pooled budget applies only to usage credits. A team on Premium seats can therefore use a pooled budget if usage credits are turned on, with the shared monthly amount covering those credits alone.